Enterprise-managed auth, which lets Claude admins provision Model Context Protocol (MCP) connectors through their identity provider, launched on June 18, 2026 as a beta. It was available then to customers on the Claude Team and Enterprise plans, and those customers had to apply for access to get started. Anthropic later announced general availability, on August 24, 2026.